**Why is `next_page` always null when I call Get Artifact Activity? Am I missing rows?**

Nothing is missing. Without `group_by[]`, the Claude API endpoint `GET /v1/organizations/analytics/artifacts` returns its whole cube of `artifact_type` and `is_shared` buckets in one response, so `next_page` is always null. Only grouped queries paginate, because grouping by `product`, `user_id` or `rbac_group_id` multiplies the rows.

For a grouped query, copy the `next_page` value from one response into the `page` query parameter of the next request. The cursor is opaque, so pass it along unchanged. The `page` parameter is valid only together with `group_by[]`, since the ungrouped cube is never paginated.